**Questions and answers: beta features alongside async tools**

*What are async tools?* They are a Claude Messages API pattern for custom tools that take minutes. The application answers the call immediately with a `tool_result` marked `status: "running"`, declares the wait tool (`wait_20261101`) in `tools`, and sends the final result later.

*Is there a beta header to switch them on?* No. Async tools work without a beta header and without the beta Messages call.

*When does `client.beta.messages.create` matter, then?* It matters when the same request uses some other feature that is in beta. Server-side `fallbacks` is one example. Such a request goes through `client.beta.messages.create` and carries the beta header of that feature. Fallback models also have a rule of their own when combined with async tools, so check it before enabling them.

*Will a Python or TypeScript loop need rewriting after the switch?* It will not. In those two SDKs the beta types already include both `status` and the wait tool. The edits are limited to the `create` call and the names of the types.

*Which names does a Python loop use?* It imports these from `anthropic.types.beta`:

| Regular type | Beta type |
| --- | --- |
| `ToolUnionParam` | `BetaToolUnionParam` |
| `MessageParam` | `BetaMessageParam` |
| `ToolResultBlockParam` | `BetaToolResultBlockParam` |
| `ContentBlock` | `BetaContentBlock` |

*And a TypeScript program?* Its four types live under `Anthropic.Beta`: `Anthropic.Beta.BetaToolUnion` for entries in `tools`, `Anthropic.Beta.BetaMessageParam` for messages, `Anthropic.Beta.BetaToolResultBlockParam` for results, and `Anthropic.Beta.BetaContentBlock` for response content. The Python tool type ends in `Param`, while the TypeScript tool type does not.